**Q: Our Anthropic organization webhook got switched off. How do I turn it back on from Terraform?**

You can't do it from Terraform; use the API. In the Anthropic Terraform provider, the `state` attribute of `anthropic_beta_organization_webhook` tells you whether deliveries are sent to the endpoint, and its value is either "disabled" or "enabled". Terraform does not change `state`. Disabling an endpoint goes through the API, and so does enabling it again after the API has disabled it. Terraform can still help you diagnose the problem: when Anthropic disabled the endpoint automatically, the read-only `disabled_reason` attribute says why.